Kenji is writing a fantasy novel with Claude's help and also uses Claude to draft work emails. He put details about his invented kingdom into his account-wide settings, and now that guidance is present even when he asks for a meeting summary.

Project instructions fit this case better. They help Claude understand the specific context and requirements of one particular project, and they apply only to chats within that project. Kenji can move the kingdom's history, character names and style requirements into the instructions of a project for the novel.

Chats outside that project do not receive those instructions, so his work emails are left alone. His account-wide Instructions for Claude can then hold only the general preferences he wants everywhere.